# Reference: writing patterns for hookify rules

In the hookify plugin (from Anthropic's anthropics/claude-plugins-official repository), a rule is a markdown file whose frontmatter includes a `pattern` and an `event`. The `pattern` is a regular expression in Python regex syntax. The `event` is one of five values: `bash`, `file`, `stop`, `prompt` or `all`.

**Syntax elements**

| Element | Meaning |
|---|---|
| `\s` | whitespace |
| `\.` | literal dot |
| `\|` (the pipe character) | OR |
| `+` | one or more |
| `*` | zero or more |
| `\d` | digit |
| `[abc]` | character class |

**Sample patterns**

- `rm\s+-rf` matches "rm -rf".
- `console\.log\(` matches "console.log(".
- `(eval|exec)\(` matches "eval(" or "exec(".
- `\.env$` matches files ending in .env.

**Patterns in complete rules**

The hookify help pairs patterns with events in its example rules. `block-chmod-777` combines `event: bash` with `pattern: chmod\s+777`, and its message calls chmod 777 a security risk and advises specific permissions instead. `warn-console-log` combines `event: file` with `pattern: console\.log\(` and reminds the reader to remove debug logging before committing. `require-tests` combines `event: stop` with `pattern: .*` and asks whether tests were run before finishing.

**When a pattern fails to match**

Three remedies are suggested in the hookify help: test the regex separately, look for escaping issues (patterns should be unquoted in the YAML), and try a simpler pattern first before refining it. Import errors are a separate problem, for which the help advises running `python3 --version` to confirm that Python 3 is available and verifying that the plugin is installed correctly.